**I just corrected our billing details on our Claude Team plan. When will the last few invoices refresh to show the new info? Our bookkeeper is waiting on them.**

They won't refresh. On a Claude Team plan, updates to billing details apply only to future billing cycles, and previously completed invoices cannot be updated retroactively. If you added or changed a Tax or VAT ID in Billing Settings today, for example, the invoices that were already completed stay as they were, and the new details take effect on the billing cycles that follow. Your bookkeeper should look for the corrected information on upcoming invoices.